After tidying up her Claude Code setup last week, Hye-jin finds that reviewing her uncommitted changes looks different from what her teammate sees when they pair. Both run `/diff`, yet her view seems to be an older design.

The cause is a disabled mod. The diff panel, which opens beside the conversation in fullscreen rendering, and the diff dialog, which opens above the prompt in the classic renderer, both come from `cc-plugin-diff`. It is one of the mods built into Claude Code. When that mod is disabled in `/plugin`, the `/diff` command still works, but it opens Claude Code's earlier panel and diff viewer instead.

Hye-jin had switched off `cc-plugin-diff` during her cleanup. If she prefers the earlier panel and viewer, she can leave the mod disabled. Her teammate's view is the one `/diff` gives while the mod is on.